An Owner at a software company moved all design work from claude.ai/design to Claude in the autumn. Unhappy with how one design system looks now, she plans to delete its artifact in Claude and run the bulk move again to get a fresh copy.

That plan won't work. A later move from standalone Claude Design doesn't update a design system that has already moved. Moving many projects at once, including with "Move everything," skips it, even after its artifact is deleted.

Deleting would also remove the artifact's link, version history, comments, and any changes or sharing made in Claude. An admin or the Primary Owner can delete the artifact but can't move someone else's design system. She should make her changes in Claude, and contact support before deleting anything if she's unsure.